**By domain, by task or by step: choosing how to divide Skill content**

Content in an Agent Skill can be cut along more than one line. The Skill's main file, `SKILL.md`, gives Claude an overview and links to further files. Three questions help pick the cut.

**Do requests fall into separate subject areas?** Divide by domain, with one file for each. Anthropic's illustration is a data analysis Skill: for a question on sales metrics, Claude has to read only the sales-related schemas and can ignore finance and marketing data. Avoiding irrelevant context holds token usage down and keeps the context focused.

**Do requests ask for different operations on the same kind of file?** Divide by task. Anthropic's DOCX Processing example has a "Creating documents" heading, which prescribes docx-js and links `DOCX-JS.md`. A second heading, "Editing documents", says to modify the XML directly for simple edits and links `REDLINING.md` and `OOXML.md` for advanced needs.

**Is the request a single long process?** Divide by step. No scripts are required for this, as Anthropic's research synthesis checklist shows:

```
Research Progress:
- [ ] Step 1: Read all source documents
- [ ] Step 2: Identify key themes
- [ ] Step 3: Cross-reference claims
- [ ] Step 4: Create structured summary
- [ ] Step 5: Verify citations
```

Step 3 confirms that each major claim appears in the documents and records which one supports it. Step 4 groups findings by theme, giving the main claim, the supporting evidence and any conflicting viewpoints. Step 5 checks that each claim references the correct document, and the instruction for incomplete citations is to go back to Step 3. The same checklist pattern works for any complex, multistep process.